**Lecture Notes: Who Speaks to a Claude Managed Agents Session, and Why**

An application influences a Claude Managed Agents session by posting events to `POST /v1/sessions/{id}/events`. There are six types, and their names reveal a split: five start with `user.`, and one, `system.message`, carries privileged system-level context on supported models. The five `user.` events fall into two groups according to who takes the initiative.

**The application initiates.**

- `user.message` delivers a message from the user.
- `user.interrupt` cuts in on an agent that is currently running.
- `user.define_outcome` launches an iterate loop whose work is graded against a rubric.

**The application responds to a tool call.**

- `user.tool_confirmation` answers a tool call that has paused for approval, either allowing it or denying it. Such a pause arises under `always_ask`, and also under `auto` whenever the server reached no determination about the call.
- `user.custom_tool_result` returns the outcome of a custom tool call to the session.

Consider a code-maintenance agent. A developer types a request, which travels as `user.message`. The agent calls a custom tool that looks up open tickets, and the application sends the lookup's output as `user.custom_tool_result`. Next the agent attempts a tool call set to `always_ask`; the developer reviews it, and the decision goes back as `user.tool_confirmation`. If the agent heads the wrong way while working, `user.interrupt` is the event to send.

The response group carries a state worth remembering. A session that is blocked on `user.custom_tool_result` or `user.tool_confirmation` sits idle with `stop_reason: requires_action`. An application using `auto` should still be ready to send confirmations, since `auto` can leave a decision to it.